**First week with Managed Agents. How would I loop over everything that has happened to one particular memory file, in Python?**

Use the version list and restrict it to that memory. Claude Managed Agents memory stores (public beta) keep a memory version, an immutable `memver_...` snapshot, for each mutation of a memory. Pass the store's ID as the first argument and the memory's `mem_...` ID as `memory_id`:

```python
for v in client.beta.memory_stores.memory_versions.list(store.id, memory_id=mem.id):
    print(f"{v.id}: {v.operation}")
```

Each printed line shows a version ID and its operation, which is `created`, `modified` or `deleted`. The most recent change comes first. This listing returns metadata only unless you add `view="full"`, which includes `content`. If `client.beta.memory_stores` is missing from your Python SDK, upgrade to the latest release.